**Q: I asked Claude to do something on a website, and it hit a sign-in screen. Is there a way to let it log in without me pasting my password into the chat?**

Yes, if you keep your logins in 1Password. 1Password for Claude lets Claude finish browser tasks that require signing in by drawing on logins you've already stored there. The password never goes through the conversation: 1Password fills the credential straight onto the web page, so Claude doesn't see your password or your one-time code.

The integration is in beta for paid plans (Pro, Max, Ultra, Team, Enterprise) in Claude Desktop on macOS, and it depends on Claude in Chrome. On Team and Enterprise plans it is off by default.